# Incident Review: A Shared Build Setting Broke Our Claude Calls

**What happened.** An invoicing service that calls the Claude API through the Anthropic Java SDK began throwing an exception at runtime after a routine release. No application code had changed.

**Cause.** The SDK relies on Jackson, a JSON library, to serialize requests and deserialize responses. Left alone, it depends on Jackson 2.19.4, and it is compatible with any release from 2.13.4 upward. A company-wide Maven configuration had overridden that default with a release older than 2.13.4. The SDK checks the Jackson version at runtime and throws when it detects an incompatible one, which is the exception we saw.

**Option we rejected.** One engineer proposed silencing the failure with `checkJacksonVersionCompatibility`, which is available on `AnthropicOkHttpClient` and `AnthropicOkHttpClientAsync` and disables the version check. It exists for developers who hit the exception while being certain that their version is compatible. Ours was below the supported minimum, so we did not qualify. Even when the certainty is there, nothing guarantees that the SDK works correctly with the check off.

**Fix.** We removed the override so that the service returned to 2.19.4. We chose that over pinning the minimum because older Jackson releases have bugs that can affect the SDK. It does not work around all of them and expects users to upgrade Jackson instead.

**Follow-up.** SDK logging was off during the incident. It is controlled by the `ANTHROPIC_LOG` environment variable, so staging now starts with:

```bash
export ANTHROPIC_LOG=info
```

Responders can set `ANTHROPIC_LOG=debug` when they want more verbose output.